**A scoped Claude Code rule that acts unscoped**

If a rule in `.claude/rules/` was meant for certain files but behaves like a rule with no file restriction, check its YAML. Claude Code handles unparseable YAML between the `---` markers by disregarding the frontmatter, `paths` patterns included, and loading the rule as though it had no `paths` field. Rules without `paths` are the kind loaded at launch. To see what the parser objected to, start Claude Code with the debug flag: `claude --debug`.